Either Claude Opus 4.8 or Claude Opus 4.7 was an acceptable destination for teams that had to move their high-speed workloads off Claude Opus 4.6, according to the deprecation announced on May 28, 2026. The time to act was limited, with removal planned for approximately 30 days after launch. The deprecated item was fast mode for Claude Opus 4.6, the premium-priced option for significantly faster output token generation.